`jq` can print the `iss` (issuer) claim of a JWT that Workload Identity Federation on Claude Platform rejected. With the token stored in `$JWT`, run:

```bash
jq -rR 'split(".")[1] | gsub("-";"+") | gsub("_";"/") | @base64d | fromjson | .iss' <<< "$JWT"
```

Compare the output byte for byte with the `issuer_url` registered for the issuer. Anthropic requires the two to be exactly equal, so a different scheme or an extra trailing slash results in `401 authentication_error`.